**The older `projectInstructions` key**

`projectInstructions` was the first key for the option of Claude Code's agents-md plugin, now named `instructionFiles`. A value still stored under it is honoured for now, provided `instructionFiles` reads as its default. The mapping is `none` to `managed-only`, `claude` to `claude-md`, `agents-fallback` to `claude-md-or-agents-md`, and `both` to `claude-md-and-agents-md`. Any other value reads as `claude-md`, never as the default. Once `instructionFiles` is set to something other than its default, the old key is not read and the transcript says to remove it.